"Claude account with subscription" is the login method in Claude Code, Anthropic's terminal coding tool, that links a Team or Enterprise plan. Start a session in the terminal:

```
claude
```

When prompted during setup or first use, select "Claude account with subscription", which routes you to an OAuth prompt. There, select your Team or Enterprise plan and click "Authorize". The subscription is then linked to Claude Code.